**`TelemetryDestinationState` (Claude API)**

`TelemetryDestinationState` says whether a telemetry destination, an OpenTelemetry destination registered with the Claude API, receives deliveries. It takes one of two forms:

```
TelemetryDestinationState = TelemetryDestinationStateEnabled or TelemetryDestinationStateDisabled
```

A caller can set either state. In some cases the API also disables an enabled destination on its own, and the OpenTelemetry export guide describes when that happens.